A homework helper resends the entire conversation whenever a follow-up turn comes back with a 404. After a typo slips into the model name, the app keeps resending and keeps failing.

Its developer is using message threads, a beta feature of the Claude Messages API behind the `message-threads-2026-08-12` header. A thread stores the conversation temporarily, and continue requests extend it. When the API can't extend it, the continue request gets a 404 whose `error.details.error_code` is `thread_not_found`. The response gives no reason for the failure.

The status code alone isn't enough to decide on a replay, because asking for a model that doesn't exist produces a 404 as well. The handler should read `error.details.error_code` first. If the value is `thread_not_found`, it sends the full conversation in a new create request with `system` and `tools`. In the typo case, the model name is what needs correcting.